**Can a comment be restored after someone clears an attestation in claude.ai?**

*I assumed there was an undo or a recycle bin somewhere on the Security posture page.*

The deletion cannot be undone. When you clear an attestation on the Security posture page in claude.ai, the comment saved with it is deleted permanently. This applies to a comment you can read and equally to one that is hidden from you, for example because your organization's data-handling settings hide it or because it failed to load. An attestation that looks comment-free on your screen may therefore still lose a stored comment. If a message about a hidden or unloaded comment is what brought you to **Clear attestation**, leave the attestation alone and follow that message's first step instead.